How can the developer of a film-festival schedule assistant tell that the early-morning priming call stored anything? The reply from Claude is blank, so for now she times the next request with a stopwatch.

The response already holds the answer. Her call is a prompt cache pre-warm, a Messages API request with `max_tokens: 0` and a `cache_control` breakpoint on the system prompt. The field `usage.cache_creation_input_tokens` confirms that a write occurred. Part of an example response from `claude-opus-5-6`, with a default `{"type": "ephemeral"}` breakpoint:

```json
"usage": {
  "input_tokens": 8,
  "cache_creation_input_tokens": 5120,
  "cache_read_input_tokens": 0,
  "cache_creation": {
    "ephemeral_5m_input_tokens": 5120,
    "ephemeral_1h_input_tokens": 0
  }
}
```

Here 5120 tokens were written, all into the 5-minute cache and none into the 1-hour cache. Nothing was read from an earlier entry, and `input_tokens` is 8.